A client that retries only on errors covers half of the early cutoffs that a Claude Managed Agents (beta) session stream can have. In Rust, the server-sent events (SSE) stream may also finish quietly while the turn is still unfinished. Treat the quiet end and the error alike, by reopening the stream and reading the session's event history for whatever was missed. The two outcomes surface at the same call, `stream.try_next()`:

```rust
// Can yield no further event, or fail, before the turn is over.
let next = stream.try_next().await?;
```